Archive is the terminal lifecycle state of an agent in Claude Managed Agents, reached by calling `POST /v1/agents/{id}/archive`. An archived agent, the stored configuration that sessions reference by ID, becomes read-only. Sessions that already exist keep running, but no new session can reference it. The step is permanent: there is no unarchive, and agents have no `delete` either. A production agent should never be archived as routine cleanup.